`design_project_published` and `design_project_unpublished` are a pair of activity types in the Compliance API feed, `GET /v1/compliance/activities`. Both concern Claude Design templates and design systems. The first means a template or design system was published, making it discoverable by everyone in its organization. The second means it was unpublished, which removes it from the organization's shared gallery. Either name can be passed in the `activity_types[]` filter.